A hobbyist planning road trips wrote a script in which a small model downloads web pages and pastes their full text into a large model's prompt. His bill hardly moved, since the expensive model still reads everything.

The orchestrator pattern in Managed Agents (beta `managed-agents-2026-04-01`) saves money through context separation. The frontier orchestrator sends only small delegation messages and receives only distilled reports. Each worker searches and fetches in its own session thread, so the megabytes of search results and pages behind a report never cross the orchestrator's context.

To set this up, he gives the worker `web_search` and `web_fetch` and tells it to finish with `send_to_parent`. The orchestrator gets no tools, only a `multiagent` block of type `multiagent_20261001` that lists the worker in `subagents.predefined_agents` and disables `subagents.inline_agents` and `workflows`. The Claude Cookbook notebook on the pattern defaults to `claude-fable-5-1` for planning and `claude-sonnet-5-5` for reading.